**Q: Our account rep confirmed we're approved for Access Transparency. So access events are being logged from now on, right?**

Not on the strength of the approval. Being approved and having the feature on are different states: the approval alone doesn't turn on Access Transparency, which records Anthropic personnel's views of your covered content as `anthropic_access` events on the Compliance API Activity Feed.

The approval matters when you attach a customer-managed encryption key (CMEK). Anthropic can refuse the key unless you have the approval and the Compliance API is on, and attaching the key can then turn on Access Transparency. As for who has it: organizations with Enterprise Frontier Safeguards or Enterprise Data Controls get the approval included, while other organizations request it from their Anthropic account representative.